Aiko's Claude Code mod tidies files, shows diffs and opens web pages. At her organization under HIPAA, she needs to know which deny rules each action meets.

The `hipaa-default` mod translates each call into simpler ones. `$.fs.remove`, `$.fs.rename` and `$.fs.copy` are checked as `$.fs.write` of each path they change and `$.fs.read` of the one they read. Where a `Bash` or `PowerShell` rule is set, they are then checked as `$.process.run` of `rm` and `rmdir`, `mv` or `cp`. A `$.fs.write` of non-UTF-8 bytes also meets those rules as a `tee` line with its path.

Core's Git answer to `$.vcs.diff` is checked as `$.process.run` of `git diff`, `$.fs.list` of each folder down to a file it would name, and `$.fs.read` of one it would patch. An opened page is checked as `$.process.run` of the opener, with the page's URL.